**`claude-haiku-4-5-20251001` in Anthropic's definitions-based moderation code**

`claude-haiku-4-5-20251001` is the model ID that the Python example `moderate_message_with_definitions` passes to the Claude API, and a Haiku model is chosen there for lower costs. The request sets `max_tokens` to 200 and sends the whole moderation prompt, `assessment_prompt`, as a single user message. Afterward the code picks the first content block whose type is `"text"` and decodes it as JSON. Here `client` is an existing Python SDK client:

```python
response = client.messages.create(
    model="claude-haiku-4-5-20251001",
    max_tokens=200,
    messages=[{"role": "user", "content": assessment_prompt}],
)

text_block = next(block for block in response.content if block.type == "text")
assessment = json.loads(text_block.text)
```